**`CLAUDE_CODE_SCROLL_SPEED` in Claude Code**

`CLAUDE_CODE_SCROLL_SPEED` sets the mouse wheel scroll multiplier in Claude Code's fullscreen rendering. Any positive value up to 20 is accepted. Fractions below 1, such as `0.5`, slow accelerated trackpad and wheel scrolling in terminals that already amplify wheel events. A value of `3` matches `vim` if the terminal sends one wheel event per notch without amplification. The JetBrains IDE terminal is an exception: the variable is ignored there, and Claude Code uses its own scroll handling.

```bash
export CLAUDE_CODE_SCROLL_SPEED="0.5"
claude
```